The 4D workflow in Claude Academy's AI Fluency for K-12 Educators course is named for four competencies that each begin with the letter D. They are Delegation, Description, Discernment, and Diligence. Educators in the course practice each competency separately and then combine all four on a real task from their own work with AI.